**An Azure subscription with no Claude activity in it**

An engineering firm is building an internal tool that summarizes site reports for its own staff. The developer picked an Azure subscription to connect to Anthropic. Access was verified, but the link didn't happen, and the screen says that no usage was found.

The full message from Claude Platform's Verification Portal is “No Claude usage found in Microsoft Foundry for this subscription”. The Azure setup can stay untouched, since access passed verification. The developer should check that the firm uses Claude in this particular subscription, and then choose:

* If no Claude model is deployed there, deploy one and link the subscription again.
* Otherwise, contact the Anthropic account team.

These steps suit an internal tool like this one. A company whose own customers use Claude through its product skips linking again and contacts the account team.